A developer is writing a Rust backend for a bookkeeping app. Users send in PDF statements, and she wants Claude to read them. Before writing any code she starts hunting for a special header to switch on file support, and she wonders whether she needs a separate client for uploads.

She needs neither. In the Anthropic Rust SDK, the Files API (the Claude Platform feature for uploading files and referring to them by ID) is reached through `client.files()` on the same client that sends messages. No beta header is required.

```rust
use anthropic::Upload;

let upload = Upload::from_path("report.pdf").await?.content_type("application/pdf");
let file = client.files().upload(upload).await?;
```

Every other file operation also goes through `client.files()`: `download`, `list`, `retrieve_metadata` and `delete`.